Overnight, a test run for a hospital scheduling tool came back with dozens of failures. Ben, the tester on duty, suspects that many share one cause and that some are not faults in the product at all. He has to sort the Qase run before developers arrive.

The Quality Supervisor plugin in the Claude marketplace includes `triaging-test-failures` for this sorting. Its listing describes three steps for the failures in a Qase test run. It clusters them by error signature, so failures showing the same error are grouped. It separates real product bugs from three kinds of noise: automation, environment, and flaky. It also files defects. A flaky test, in the plugin's terms, is a case that both passes and fails. Ben points Claude at the overnight run and asks it to triage the failures, the kind of request the listing says the component is for.